**Is removing the oldest screenshot each turn the tidiest way to cap history?**

*New to agent loops. My plan for Claude's computer use tool: one screenshot in, one screenshot out.*

That schedule invalidates the prompt cache on every single turn. Remove several screenshots at once instead, so the cache survives between cleanups. A reasonable default is to prune every 25 turns and keep the last three screenshots.

One case calls for a tighter schedule. Claude API requests with more than 20 images face a stricter limit on each image's width and height. If your screenshots exceed that limit, prune often enough that a request never holds more than 20 images.

Check your model first, too. On models with preserved thinking, pruning invalidates later thinking, so on-demand compaction (beta) is preferred there.